For a person who wants to recognize what an AI fluency behavior looks like and find specific tactics to try during everyday work, Claude Academy has a quick reference that serves both purposes. It pairs the behaviors cited in the Anthropic Education Report: The AI Fluency Index with tactics for day-to-day use. This resource is the tutorial about behavioral indicators for the 4 Ds of AI fluency.